The Anthropic Go SDK, imported as `github.com/anthropics/anthropic-sdk-go/v2`, serializes request fields with the `omitzero` semantics that came with the Go 1.24+ release of `encoding/json`. No single rule covers every zero value. The field's type and its struct tag decide whether a zero goes into the request body or query. A required `int64` left at zero is sent, a `param.Opt[T]` (the type of most optional primitives) is sent only once it is set, and an unset struct other than `time.Time` is dropped.

```go
p := anthropic.ExampleParams{ // illustrative type
	ID:     "id_xxx",           // required property
	Origin: anthropic.Origin{}, // zero value is considered omitted
}
```